**Q: What do real prompts to `/validate-data` look like?**

The `/validate-data` command in Anthropic's Data Analyst plugin takes the analysis to review as its argument. The skill gives three examples. One reviews a quarterly revenue analysis before it goes to an exec team. Another checks a churn analysis comparing Q4 to Q3 when Q4 has a shorter measurement window. The third checks the logic of a conversion-funnel SQL query together with its results.

```
/validate-data Review this quarterly revenue analysis before I send it to the exec team: [analysis]
```

```
/validate-data Check my churn analysis -- I'm comparing Q4 churn rates to Q3 but Q4 has a shorter measurement window
```

```
/validate-data Here's a SQL query and its results for our conversion funnel. Does the logic look right? [query + results]
```